`workspace:developer` is a scope that an `anthropic_federation_rule` can grant through its `oauth_scope` argument. A GitHub Actions workflow running the Anthropic Terraform provider under such a rule is able to manage resources inside its Claude API workspace. Organization resources are excluded. That covers the workspace, the service account, the federation issuer and the federation rule that were set up for the workflow in the first place.